# True or false: EFS customer-owned storage on Amazon S3

Each claim concerns the bucket that holds Sealed Safety Data for Enterprise Frontier Safeguards (EFS), a beta feature, on Claude Platform.

**1. A bucket in `ap-northeast-1` makes inference run there.** False. The region sets only where the cloud provider stores the objects; model inference and Anthropic's processing are unaffected.

**2. Any AWS region works.** False. The bucket and its KMS key go in `us-east-1` (recommended), `us-east-2`, `us-west-2`, `eu-central-1`, `eu-west-1`, `ap-northeast-1` or `ap-southeast-2`, and the bucket can't change region afterward.

**3. The setup file turns on S3 Object Lock.** False. Object Lock is off. Versioning is on, public access is blocked, ACLs are off (`BucketOwnerEnforced`), and default encryption uses the KMS key by its ARN with S3 Bucket Key on.

**4. Everything is kept about 7 years.** False. Transcripts and Safety Case summaries expire after 28 days, with earlier versions deleted 3 days later. The 2,555-day expiry applies to other Safety Case files, your team's responses among them, whose earlier versions stay 2,555 days after being superseded.

**5. The bucket can also serve EFS on Amazon Bedrock.** False. Use a different bucket for that.

**6. An account made with Sign up for AWS (new) needs a policy exception for Anthropic.** True. Its AWS-managed organization policies include a resource control policy (RCP), `ManagedAccountResourceControlPolicy`, with the statement `DenyAnyoneOutsideMyOrgAndAWS`. For other accounts, ask whoever manages the organization's policies whether an RCP denies AWS STS actions to outside principals; if none does, no change is needed.